An engineer at a catering-software company has spent an afternoon hunting for a self-service button that connects the company's Azure setup to its Anthropic account. The menu planner uses Claude in Microsoft Foundry on a deployment hosted on Anthropic, and each caterer's requests should be credited to that caterer.

That attribution comes from user profiles, which for Foundry are created in an organization on the Claude API. The connection is requested from the Anthropic account team. The thing being linked is the organization that holds the Foundry resource, and the team needs two values:

- the Azure tenant ID of the Foundry resource
- the ID of the organization that creates the user profiles

After sending both, the engineer waits for the team to confirm the link. Sending a profile ID from the Claude API organization earlier returns a `400`. After confirmation, it goes in the `anthropic-user-profile-id` header.